**Daffy MCP and the donor-advised fund behind it**

Daffy MCP is a plugin in the Claude marketplace. Its listing sums up its purpose in one line: "Check your Daffy fund, donations and charities". Once it is added to Claude, a Daffy member can ask about their charitable giving from within Claude.

The plugin connects to Daffy, which the listing describes as a donor-advised fund, meaning "one account for all your giving". By the listing's account, a member adds cash, stock or crypto to the fund and gets the tax deduction at the time of the contribution. The fund can be invested to grow tax-free. The member then gives to any of 1.5 million+ US charities whenever they are ready. In this description, the deduction is tied to putting assets into the fund, while the timing of gifts to charities is left to the member.

Because the fund holds money and can be invested, one group of questions that Daffy MCP handles concerns the state of the fund itself. The listing puts these under the heading "Know where you stand", and names four things a user can ask for in Claude:

1. the balance of the fund;
2. how much the user can give right now;
3. how the fund is invested;
4. how the fund has performed.

Two conditions apply to using the plugin. The user needs a Daffy account (daffy.org), and Daffy MCP is available to Daffy members in the US.